A weekly report for a marketing-copy generator counts how many briefs Claude declined, but the single total tells the team nothing about which kinds of brief need rewording. The C# developer would like to group the declines by reason.

The Messages API response already carries that information. When `StopReason` is `"refusal"`, the response includes a structured `StopDetails` object with a category and an explanation. In the Anthropic C# SDK, the code tests the stop reason, pattern-matches `StopDetails` so that it is non-null, and reads both fields:

```csharp
if (response.StopReason == "refusal" && response.StopDetails is { } details)
{
    Console.WriteLine($"Category: {details.Category?.Raw()}");
    Console.WriteLine($"Explanation: {details.Explanation}");
}
```

The value of `details.Category?.Raw()` works as the grouping key for the report, and the `?.` guards against a null category. `details.Explanation` can be listed beside each declined brief.